**Q: What does the webhook example in the Zoom plugin actually run on, and which routes do I end up with?**

Pattern 1 (REST API + Webhooks) in the guide "Retrieve Meeting Details and Subscribe to Events", part of the Zoom plugin at `partner-built/zoom-plugin` in anthropics/knowledge-work-plugins, is a Node.js server built on Express. It loads three modules:

```javascript
const express = require('express');
const axios = require('axios');
const crypto = require('crypto');
```

The server listens on port 3000 and has two endpoints. `GET /api/meetings/:meetingId` fetches a meeting from Zoom and starts tracking it. `POST /webhooks/zoom` is the webhook receiver, where Zoom's event notifications arrive over HTTP. In that code, `axios` makes the calls to Zoom and `crypto` computes the HMAC hashes used to check incoming requests.